**Sentry error reports in Claude for M365 (Claude account sign-in)**

Sentry error reports from the Claude for M365 add-in describe a failure and, with a Claude account sign-in, identify the user by account ID. Each one carries the error type, the place in the add-in's code where it happened, the name of the failed tool, and other failure details such as IDs and counts. A report also lists the hosts the add-in contacted, which can include a connector's host, and the add-in pages visited before the error. The browser's user agent string is included whole; it names the operating system and usually the browser and its version.